`uploadVB` and `delVB` are the two Zoom Accounts API operations for virtual background files. The first uploads files with a `POST` request and the second deletes files with a `DELETE` request. According to the Accounts reference in the Zoom plugin for Claude, both act on the same path under the account's settings:

```
POST   /accounts/{accountId}/settings/virtual_backgrounds   uploadVB
DELETE /accounts/{accountId}/settings/virtual_backgrounds   delVB
```